A shortlist of metrics worth adding and a clickable prototype were the results of one brainstorming conversation that Anthropic describes. The starting point was an Anthropic data scientist's idea for an analytics dashboard. Access to the team's usage data let the model identify problems that go unnoticed for weeks and rank the metrics that would have caught them earlier. The model was Claude Fable 5, working in Claude Cowork.